**A First Pass at Debugging the Zoom Video SDK for Web**

The Zoom plugin is a partner-built Claude plugin, kept in the GitHub repository anthropics/knowledge-work-plugins, for planning, building and debugging Zoom integrations. Its Video SDK skill includes a web troubleshooting guide, which opens with six questions to ask when something is not working:

1. Did the code follow the lifecycle `createClient() → init() → join() → getMediaStream()`?
2. Was `getMediaStream()` called after `join()` completed?
3. Is the app listening for `peer-video-state-change`?
4. Does it use `attachVideo()` rather than the deprecated `renderVideo()`?
5. Did the user grant camera and microphone access?
6. Is the browser supported?

For the last question, the guide lists Chrome 80+, Firefox 75+ and Safari 14+ as the supported browsers.

The first two questions concern order. A call to `client.getMediaStream()` made before `join()` has finished returns `undefined` or `null` instead of a stream. Awaiting the join first corrects this:

```javascript
// WRONG
const stream = client.getMediaStream();  // undefined!
await client.join(...);

// CORRECT
await client.join(...);
const stream = client.getMediaStream();  // Works!
```

Questions three and four match a different symptom: a video element is created but shows black or nothing. The guide names three causes for it. The app may have no listener for the `peer-video-state-change` event, it may be calling the deprecated `renderVideo()` where `attachVideo()` belongs, or it may never append the returned element to the DOM, the browser's tree of page elements. That third cause has no line of its own in the checklist, so blank video that passes all six questions still calls for a check that the element was appended.